Results are in for two experiments on a Claude-powered fleet-maintenance assistant, both predicted to shorten its replies. Experiment A shows fewer output tokens but the same overall cost. Experiment B is clearly cheaper, though its output length never moved. The developer feels each earned partial credit.

Under the adoption gates of an eval-driven cost-reduction search (quality band, cost margin and mechanism, all required), neither is adopted. The mechanism is the predicted reason a change should save money. Experiment A is a cost tie with the right mechanism, which makes it an edit that didn't bite. Experiment B is a cost win with the wrong mechanism, an unexplained confound that will not survive contact with production.

Both go into the log as rejections, and the incumbent configuration stays in place for the next round.